**Hardware Buddy folder push**

Folder push is a file transport in the Hardware Buddy BLE protocol, the Bluetooth LE wire protocol that the Claude desktop apps speak to maker devices. It is documented in REFERENCE.md of the anthropics/claude-desktop-buddy repository. The Hardware Buddy window has a drop target, and dropping a folder on it streams the folder's flat contents to the paired device. The transport is content-agnostic: it carries GIFs, config blobs, firmware images or anything else, provided the total stays under 1.8MB.